A school-lunch menu translator parses Claude API failures into a strict enumeration and throws on any value outside its list. Its author wonders whether that list is safe to freeze.

It is not. The set of error codes, the specific causes that some errors carry in `error.details.error_code`, can grow. Under the API versioning policy, the values inside error objects can also expand, and new `type` values can appear. A parser that rejects the unfamiliar would turn an ordinary API error into a crash in the translator.

When an error has no code, or has a code that the program does not recognize, handle it by its `type` or its HTTP status:

```python
error = body["error"]
code = error.get("details", {}).get("error_code")
handler = by_code.get(code) or by_type.get(error["type"]) or by_status(status)
```

Here `by_code`, `by_type` and `by_status` are the app's own lookups. `ErrorDetails` in the API reference lists every code.